**Our team treats everything as code: prompts, configs, the lot. Uploading skill files by hand feels like a step backward. Does Claude Managed Agents have something for people like us?**

It does: loading skills from a GitHub repository. This option exists for teams that want skills to come from their codebase instead of being uploaded. You keep the skills in a `.claude/skills` directory at the repository's root, and a session discovers them when it starts.

The skills then stay in the repository beside the rest of your code. For the other pieces of your setup, the `ant apply` command of the Anthropic CLI keeps agents, environments and skills as version-controlled files and records an agent's ID in `claude-lock.json`.